**The `thinking` parameter in the latency optimization notebook**

The `thinking` request parameter of the Claude API takes an object with a `type` field, and the Claude Cookbook's latency optimization notebook uses three types. `"adaptive"` is the baseline. `"disabled"` switches thinking off and is the alternative for Claude Haiku 5.5. `"between_tools"` is the alternative for Claude Sonnet 5.5. For the Anthropic Python SDK, the notebook's configuration class keeps the type in a field and wraps it in a dictionary:

```python
thinking: str = "adaptive"  # or "disabled" (Haiku 5.5) or "between_tools" (Sonnet 5.5)

thinking = {"type": self.thinking}
```